Halfway through a patch to the Anthropic SDK for Go, an engineer stops over a new exported option and wonders whether the letters of an abbreviation in its name should all be uppercase.

The casing rule in the `REVIEW.md` of anthropics/anthropic-sdk-go answers her. A new hand-written public name, parameter or option with a word in the wrong case is reported as Important. In PascalCase and camelCase, an initialism such as API or ID must be in capitals, as in `APIKey` and `UserID`, unless it starts a camelCase name. A product name that isn't an initialism must keep its capitals, as `GitLab` does.

The rule has exceptions. It doesn't apply when the new name overrides or implements an existing one, or when it is the same option on another client.